**Review comments on a draft access runbook for a Claude Console organization**

The comments below respond to four sentences in a team's draft runbook for its Claude Console organization, the kind of organization used for building with the Claude API. A workspace, mentioned throughout, is a division inside that organization, such as one per team or environment.

> "Each engineer gets a single role, and that covers everything."

This is incomplete. A member has one organization role, such as admin or developer, and also has a role in each workspace they can use. Please list both for every engineer.

> "Any developer can create the key that our organization management script uses."

Managing the whole organization is the job of a Console Admin API key, and only admins create those. Name an admin as the owner of this step.

> "We need one Developer API key per workspace because a key can never span two."

A Developer API key calls Claude in one workspace or in several. Separate keys are a choice the team may make, but the stated reason is wrong. What does hold is a rule about requests: each request to Claude runs in one workspace, and any files and batches it creates stay in that workspace.

> "The nightly summarizer is a program, so it has no identity of its own."

It can have one. A service account is an identity for a program instead of a person. Code acts as a service account when it uses Workload Identity Federation or a service account key. If the summarizer uses either of these, record it in the runbook as a service account and not as a person.